A platform engineer wrote a Claude Code plugin command that calls a shell script by a path from her own home folder, and she wants a way to point at the script that is not tied to her laptop. The sample `lint` command in the plugin-structure skill's standard plugin example (plugin-dev plugin, repository anthropics/claude-plugins-official) handles this with the variable `${CLAUDE_PLUGIN_ROOT}`, which the skill presents as the means of making portable path references. The sample `code-quality` plugin bundles `run-linter.sh` in its top-level `scripts/` directory, and `commands/lint.md` says "Execute the linting script:" followed by this line:

```bash
bash ${CLAUDE_PLUGIN_ROOT}/scripts/run-linter.sh
```

To do the same, she places her script in the plugin's `scripts/` directory and replaces the personal part of her path with `${CLAUDE_PLUGIN_ROOT}`, keeping the script's location within the plugin after it.